# How to test Claude Code hook scripts

These steps follow the advanced reference (`references/advanced.md`) in the hook-development skill of the plugin-dev plugin, from `anthropics/claude-plugins-official`. A hook script reads JSON input and ends with an exit code, so it can be tested from a shell.

**1. Unit test each script.** Pipe sample JSON into it and inspect `$?`, the exit status. In the example `test-hook.sh`, a safe command must exit 0 (approve) and a dangerous one must exit 2 (block):

```bash
result=$(echo '{"tool_input": {"command": "ls"}}' | bash validate-bash.sh)
if [ $? -eq 0 ]; then
  echo "✓ Test 1 passed"
fi

result=$(echo '{"tool_input": {"command": "rm -rf /"}}' | bash validate-bash.sh)
if [ $? -eq 2 ]; then
  echo "✓ Test 2 passed"
fi
```

**2. Run an integration test over the full workflow.** Export the environment variables, call the SessionStart hook with `{}`, check that the expected file appeared, and clean up:

```bash
export CLAUDE_PROJECT_DIR="/tmp/test-project"
export CLAUDE_PLUGIN_ROOT="$(pwd)"
mkdir -p "$CLAUDE_PROJECT_DIR"

echo '{}' | bash hooks/session-start.sh
if [ -f "/tmp/session-initialized" ]; then
  echo "✓ SessionStart hook works"
fi

rm -rf "$CLAUDE_PROJECT_DIR"
```

**3. Cover failure modes.** Testing edge cases and failure modes is one of the reference's best practices. One failure that it names is an uncaught exception, such as `cat "$file_path"` on a file that does not exist. A script that handles the case checks first and exits 0:

```bash
if [ ! -f "$file_path" ]; then
  echo '{"continue": true, "systemMessage": "File not found, skipping check"}' >&2
  exit 0
fi
```